**Q: I saw a `plan-zoom-product` folder in the Zoom plugin's skills directory, so that's one of the public slash commands, right?**

No. In the Zoom plugin for Claude, from `anthropics/knowledge-work-plugins`, `plan-zoom-product` is one of the internal routing skills. The README says these remain in the plugin as automatic routing helpers but are "no longer part of the public slash-command surface."

The same group includes `plan-zoom-integration`, `choose-zoom-approach`, `design-mcp-workflow` and `debug-zoom-integration`. Each still has its own `SKILL.md` under `skills/`, which is why the folders are visible.

Some names are easy to confuse. The internal helper `debug-zoom-integration` is separate from `/debug-zoom`, the public slash workflow that triages a broken Zoom integration and isolates the failing layer.